**I bumped `--token-version` and exported the federation variables. Running setup again is the last step, isn't it?**

Two more steps follow it. Programmatic token rotation for an MCP tunnel on Claude Platform (research preview) with Docker Compose ends with three commands, in this order, from inside `mcp-tunnel/`:

```bash
docker compose run --rm setup

export TUNNEL_TOKEN=$(sudo cat data/tunnel-token)
docker compose up -d cloudflared
```

The first re-runs the setup component, which authenticates through Workload Identity Federation and performs the rotation. The second reads the token from `data/tunnel-token` into your shell, which is necessary because the compose file takes `TUNNEL_TOKEN` from the host environment. The third restarts the cloudflared container with that value.